Putting a Zoom Contact Center softphone inside a CRM, complete with contact lookup and screen-pop, relies on an iframe and postMessage events. Once the Smart Embed iframe is loaded, the integration handles `zcc-init-config-request` along with search, resize and engagement events, sends back contact search results, and routes the screen-pop within the CRM. This is the Smart Embed CRM integration, the fifth scenario in the contact-center skill of the partner-built Zoom plugin in Anthropic's knowledge-work-plugins repository.